The Claude data export, the copy of account data an individual user can request, covers Claude Duet on the Pro, Max, and Ultra plans. On those three plans it includes the user's Claude Duet chats, working notes, and scheduled tasks, but it does not include their files. Saved monthly recaps are also part of a Claude data export, with some exceptions.